To test a freshly deployed restriction, an engineer on a news aggregation product opens the Amazon Bedrock console and tries to create a long-lived key for calling Claude. The console produces one, and she files a bug saying the restriction is broken.

She tested the wrong step. The restriction is a Deny policy on `bedrock-mantle:CallWithBearerToken` and `bedrock:CallWithBearerToken` for tokens whose type equals `LONG_TERM`. It stops long-term bearer tokens (Amazon Bedrock API keys) from being used to call Bedrock, and it leaves generating them untouched. The meaningful test is a request made with a token whose IAM user the policy covers.

If her team also wants to limit who can create tokens, that takes separate policies. The Amazon Bedrock User Guide covers them under "Control permissions for generating and using Amazon Bedrock API keys".